Anthropic's model price list gives every Claude model five rates, each in US dollars per million tokens (MTok), so $5 / MTok means $5 for every million tokens. Base input tokens and output tokens are two of the five. The other three concern prompt caching: 5-minute cache writes store a prompt prefix in the 5-minute prompt cache, 1-hour cache writes store a prefix in the 1-hour prompt cache, and cache hits and refreshes read a prefix back from the cache, an action that also refreshes it.